**Design note: attachment routing for a lab notebook assistant on the Claude Messages API**

Researchers attach papers, microscope images, Word write-ups and measurement data. Our router inspects each attachment and decides how it reaches Claude. Files that we upload to the Files API are referenced by `file_id`, and their type determines the content block.

| Attachment | Preparation | Block |
| --- | --- | --- |
| PDF (`application/pdf`), plain text (`text/plain`) | Upload | `document` |
| `image/jpeg`, `image/png`, `image/gif`, `image/webp` | Upload | `image` |
| Datasets and other files (MIME type varies) | Upload | `container_upload` |
| .docx or .xlsx to be read | Convert to plain text | `text` |
| .docx with images | Convert to PDF, upload | `document` |

**Office formats.** Since `document` blocks don't support .docx or .xlsx, the Python router converts them to plain text, reads the result and interpolates it beside the instruction:

```python
with open("writeup.txt") as f:
    text_content = f.read()

block = {"type": "text", "text": f"{text_content}\n\nPlease summarize this write-up."}
```

**Illustrated write-ups.** A .docx that contains images takes a different branch. We convert it to PDF, because Claude's PDF support includes built-in image parsing and allows citations from the PDF.

**Measurement data.** When a researcher wants a dataset analyzed or visualized instead of read as text, we upload it for the code execution tool. That block has its own builder, because it has no `source` wrapper like the one in `document` and `image` blocks. The ID is a top-level field:

```python
block = {"type": "container_upload", "file_id": file_id}
```